**Linking fails for an unpublished app**

A developer trying out Claude Platform OAuth linked billing, currently in beta, may send someone to approve an app that hasn't gone live and get `access_denied` once that person clicks back to the app. Publishing the app is one way to resolve it. To keep the app unpublished, check whether the person was left off and, if so, add them to the app's **Test users** list.